**Commands and builds failing at the process limit in self-hosted Claude Code**

Commands, builds and tests can start failing in any Claude Code session that shares a process and thread limit, once those sessions together reach it. The cause is the kernel declining to create further processes or threads. Operators of a self-hosted environment (public beta, Team and Enterprise plans) can recognize the refusal on a runner by its standard message, `Resource temporarily unavailable`, which belongs to the error the refused call returns, `EAGAIN`.